The code-architect agent belongs to Feature Dev, a Claude marketplace plugin with a structured workflow for building features. It proposes multiple implementation approaches, and it presents them with clear trade-offs. The plugin deploys it as one of three specialized agents, the others being code-explorer and code-reviewer.